Ravi tried to launch Claude Code through the sandbox runtime one morning and it would not start at all. The night before, he had created an empty `~/.srt-settings.json` as a placeholder, planning to fill it in later.

That placeholder is the cause. The sandbox runtime (`@anthropic-ai/sandbox-runtime`, in beta research preview) will not start when its settings file is present but empty, unreadable, or invalid. This applies equally to `~/.srt-settings.json` and to a file supplied through `--settings`. It also stops if `--settings` points at a file that does not exist.

Ravi needs to put valid configuration in the file, following the schema in the package README, and make sure it is readable. A missing `~/.srt-settings.json` with no `--settings` behaves differently: the runtime starts on restrictive defaults.